`null` in an `agent_with_overrides` object, or `[]` for a list field, clears that field for one Claude Managed Agents session. The object is the form of the `agent` parameter that alters an agent's configuration per session. `system` and `skills` can always be cleared. The remaining three fields have limits:

- `model: null` fails with 400 `agent_model_required`, because `model` is never clearable.
- Clearing `tools` returns 400 when the session's effective `skills` is non-empty.
- Clearing `mcp_servers` returns 400 while the effective `tools` contains an `mcp_toolset` referencing one of the agent's servers.